# One question about a chart and a report together

An analyst tool in Rust should ask Claude whether a sales chart agrees with a quarterly report uploaded earlier. The developer now sends the chart and the report in separate requests and compares the two summaries by hand.

With the Anthropic Rust SDK (beta), images, documents and text can share a single user message. `MessageParam::user` accepts an array of content blocks, the individual pieces of a message. Convert each `ImageBlockParam` or `DocumentBlockParam` with `.into()`, and add the question with `ContentBlockParam::text()`:

```rust
let chart = tokio::fs::read("chart.png").await?;
let question = MessageParam::user([
    ImageBlockParam::from_bytes(chart, Base64ImageSourceMediaType::Png).into(),
    DocumentBlockParam::from_file_id("file_abc123").into(),
    ContentBlockParam::text("How do these compare?"),
]);
```

The text entry needs no `.into()` call. Pass the result to the `MessageCreateParams` builder with `.messages([question])`, and the chart, the report and the question reach Claude in one request.